**Gong history and maintained documents in call prep**

The last three Gong calls, when named in a Claude Cowork call prep prompt, give Claude enough history to spot what the buyer keeps returning to, which supplies the "what they care about" part of the sheet. The mutual action plan and the rep's own notes belong in the working folder, the local folder Claude reads from. With them there, deal status is read from documents the rep actually maintains, not just the CRM stage field.